**`subscriptions/listen` in the MCP Inspector**

`subscriptions/listen` is what the MCP Inspector's **Subscribe** button sends on a modern-era connection, meaning one that uses the 2026-07-28 revision of the Model Context Protocol. It takes the place of `resources/subscribe`, which the same button sends on legacy connections. The request includes a filter holding `resourceSubscriptions` together with any `*ListChanged` opt-ins that apply, for example `resourcesListChanged`. Confirmation comes from the server in the form of `notifications/subscriptions/acknowledged`.